**It answered once, so why are the same settings rejected now?**

A fallback model replying successfully doesn't prove that it accepts the parameters you sent, since server-side fallback might have run that attempt with different settings. This matters when you adopt the model for a new Claude API message thread (beta): values copied from the original request might be refused. Send the full conversation in a create request with parameters suited to that model and without `fallbacks`. For the `model` field, use the `model` reported in the `fallback_message` entry of `usage.iterations`.